Priya maintains a booking system for a chain of yoga studios, and she is the only developer on it. Her days are split between reading old code to remember how it works, changing files, running scripts, and jumping between the tools she already relies on. She wants help that covers all of those steps instead of only answering questions.

Claude Code fits that need. It is an agentic coding tool, meaning it takes actions toward a goal and does more than reply with text. Claude Code understands Priya's codebase, edits her files, runs commands, and integrates with the developer tools she already uses. The purpose is to help her get things done faster. She describes the task to Claude Code, and it carries out the reading, editing and command running in her project.